**We'll run three copies of our custom Google Cloud worker. Can they share one ID, or should each poll generate a fresh random one?**

Neither. For Claude Managed Agents self-hosted sandboxes (beta) on Claude Models on Google Cloud (Anthropic managed), where you write the worker yourself, each worker should have an ID that no other worker uses. Three copies need three IDs. Each copy then sends its own, unchanged ID in the `Anthropic-Worker-ID` header every time it polls for work.

The header also affects how you verify the connection. The `workers_polling` value in the environment's queue stats, which should be at least 1 when a worker is connected, counts only workers that send `Anthropic-Worker-ID`. A worker that polls without the header isn't counted.